Prize money for an amateur esports league goes out through an agent on the Claude API. Its payout tool accepts a payee as free text, and its results tool accepts any URL to post standings to. Players can message the agent, so one of them could plant a different payee in text that a tool passes along.

For a risky step, a payee, address, or URL shouldn't be used straight from Claude's tool call. The value should come from the league's own records, and there are two ways to arrange that:

* **Look it up by ID.** The payout tool takes a prize ID, and the function behind it finds the payee in the league's records.
* **Check it against a list.** The results tool compares the URL with a list that the league keeps and refuses anything else.